**We run one Claude API memory store per customer. Where can I record whose store is whose, and can I then query for a customer's store by that tag?**

Use the optional `metadata` field when you create the store with the beta `POST /v1/memory_stores` endpoint. It holds string key-value pairs meant for you as the developer, and noting the end user a store belongs to is a typical use:

```json
{
  "name": "customer memory",
  "metadata": {"end_user": "user-4821"}
}
```

Two caveats apply. The agent never sees metadata, so anything it needs to know belongs in `description`, which goes into its system prompt when the store is attached. Also, lists can't be filtered by metadata, so you can't look up a store by that tag through a list filter.